**Q: After a quote request, my Streamlit history has entries the customer never typed, yet they're labeled "user." I figured filtering on role would hide tool traffic. How does Anthropic's sample do it?**

Role won't separate them, because the Python `ChatBot` class in Anthropic's customer support guide stores Claude's tool request under `"assistant"` and the `tool_result` under `"user"`. What differs is the content type: ordinary chat messages are saved as strings, while tool exchanges are saved as content blocks. The app therefore renders a message only when its content is a string:

```python
for message in st.session_state.messages[2:]:
    # ignore tool use blocks
    if isinstance(message["content"], str):
        with st.chat_message(message["role"]):
            st.markdown(message["content"])
```

Messages that pass the check appear in a chat bubble for their role, with the text drawn as Markdown.